**Q: I run our Claude Team organization and we're not ready for the new projects beta. I assume it stays off until I opt in, so I can ignore it?**

Don't ignore it if you want it off. In eligible Team organizations, the new version of Claude projects starts turning on by default December 9, 2026. To prevent that, an Owner or Primary Owner has to click "Keep disabled" before December 9, 2026. Those same two roles are the ones who can turn it on for a Team plan. The opt-in behavior you're describing belongs to Enterprise plans, where Projects remains off during the beta until someone with owner-level access enables it.